# Streaming partial messages in the TypeScript Agent SDK

The TypeScript Agent SDK can deliver stream events in addition to complete messages. Each one is an `SDKPartialAssistantMessage`, and the SDK emits them only when the `includePartialMessages` option is true. The message has `type: "stream_event"`, and its `event` field holds a `BetaRawMessageStreamEvent`, a type that comes from the Anthropic SDK.

```typescript
import { query } from "@anthropic-ai/claude-agent-sdk";

for await (const message of query({
  prompt: "Summarize this repository",
  options: { includePartialMessages: true },
})) {
  if (message.type === "stream_event" && message.ttft_ms !== undefined) {
    console.log(`First token after ${message.ttft_ms} ms`);
  }
}
```

The check for `undefined` is needed because `ttft_ms`, the time to first token in milliseconds, is optional and appears only on `message_start` events.

Stream events cover the main session only. The type declares `parent_tool_use_id` as `string | null`, but on a partial message the value is always `null`, so it cannot tell you which subagent produced some output. Two routes give that attribution. Complete messages carry `agent_id` and `parent_tool_use_id`, and enabling `forwardSubagentText` delivers subagent text and thinking as complete messages.

Three more optional fields tie the stream to the conversation. Claude Code can set `user_message_uuid` and `user_message_uuids` on the first stream event of a turn that is not a ping, and it can set them again when the message that the turn is answering changes. They are set only under certain conditions, so code should tolerate their absence. If the turn picks up one that a restart interrupted, the events that carry those two fields also carry `resume_reason`.